**Q: I summed the Claude Tag numbers across all users and got less than the summary totals. Is per-user Slack data missing?**

The gap is expected. In the Claude API's List User Activity endpoint (`GET /v1/organizations/analytics/users`, for Claude Enterprise organizations), `claude_tag_metrics` covers Claude Tag activity in Slack only for users who have linked a Claude account. Slack users without a linked account show up solely in the `/summaries` Claude Tag counts, so per-user rows won't add up to those. The example response shows two fields in the object, `active_day_count` and `active_message_count`. On deployments that do not offer Claude Tag reporting, `claude_tag_metrics` is omitted from the response.